The `organization_id` query parameter of Get Plugin (`GET /v1/organizations/plugins/{plugin_id}`), in the Claude API's Plugins API for Claude Enterprise organizations, names a child organization to read, and it can fail in two ways. A value that is neither an organization UUID nor an `org_`-prefixed ID returns a 400. A 404 comes back when the organization is not a child of the key's parent organization, and also when the Plugins API is not available in that organization.